**Usage limits in Claude Code on Pro, Max, and Ultra plans**

Individual Claude subscriptions measure usage with up to three limits. Pro and Max plans each have a five-hour session limit and a weekly limit. Ultra plans have a weekly limit, and verified Ultra accounts have no five-hour session limit. On Max and Ultra there is also a separate weekly limit for Fable.

Claude (the web, desktop, and mobile apps) and Claude Code (the coding tool for the terminal and supported IDEs) draw on these limits together, so all activity in either one counts against the same totals. Warning messages appear as any limit gets close, and the `/status` command in Claude Code reports the remaining allocation.

The five-hour limit can arrive in the middle of a Claude Code response. In that case Claude Code may continue briefly to complete the step in progress, displaying "Usage limit reached · wrapping up". This extra work is called the wrap-up allowance. It is small and capped, it counts toward the weekly limit, and it covers only a response already underway, never a new message sent after the limit. Because it is rolling out gradually, some accounts may not have it yet.

| Plan | When the wrap-up allowance applies |
|---|---|
| Pro | Up to once per weekly usage period |
| Max | It can apply at each five-hour session limit, within the weekly limit |
| Ultra, verified | Doesn't apply, since there is no five-hour limit |
| Ultra with a temporary limit | Same as Max until the limit is removed |